**My teammate sees our MCP App on Claude's Artifacts page and I don't. My message box makes me pick Chat or Cowork, if that matters. Does it?**

It does. A choice between **Chat** and **Cowork** in the message box means that your account doesn't have the unified Claude experience, which combines the two. Global entry points, the tool marks that let people open an MCP App from the **Artifacts** page without asking Claude, appear only for users who have that experience.

The condition applies to each user separately, including developers testing their own app. On Team and Enterprise plans, an Owner or Primary Owner controls the unified experience. Until you have it, ask Claude for the app in a conversation.